**Runtime accrual follows session status, not agent activity**

Runtime in Claude Managed Agents accrues for as long as a session's status is `running`. With async tools, that includes periods when the agent does nothing except wait for one of its scripts or for a call that the server runs. The exception concerns calls that wait on you, such as an approval or a custom tool result: once nothing else runs and the session is idle, such a call accrues no runtime.